**Public repo, agent needs to push a branch. Token or no token? (Claude Managed Agents)**

Use a token. Being public only covers the clone. In the Managed Agents beta, a public repository mounted with no credentials clones successfully, and the agent can make commits in that clone, but `git push` fails. Pushing depends on `authorization_token`, the field on the `github_repository` session resource that holds the GitHub token for cloning and pushing. A Python resource entry that supports pushes looks like this:

```python
{
    "type": "github_repository",
    "url": "https://github.com/org/repo",
    "authorization_token": "ghp_your_github_token",
}
```

Omitting the field works for a public repository only when the agent's work never has to be pushed. When you do supply one, choose a fine-grained personal access token limited to the minimum permissions.